**Web tools are off, yet an outside site can still be contacted**

An image link in a forwarded customer message can make the Claude API fetch from any site, and the link itself can carry data there. Disabling web tools on your self-hosted Claude Managed Agents server doesn't prevent it. One defense is inspecting URLs from untrusted sources before the message goes to a session. The other needs an organization admin in the Claude Console, working in the organization that your server's Developer API key belongs to, and it reaches all of that organization's applications: the option to turn off images and PDFs by URL.